**We want one invoice-checking Agent Skill available in our backend, in the finance team's browser chats, and in engineers' terminals. Is there a single install procedure?**

No, each product installs it differently. A custom Agent Skill is a directory of instructions and optional resources built around a `SKILL.md` file, and how it reaches Claude depends on where it runs:

- **Claude API (your backend):** create and upload the Skill through the Skills API, the `/v1/skills` endpoints.
- **claude.ai (the finance team):** upload the Skill as a zip file. This works on Pro, Max, Ultra, Team and Enterprise plans, and code execution must be enabled.
- **Claude Code (the engineers):** keep the Skill as a directory on the filesystem. No API upload is involved.